The token counting API on Claude Platform estimates token usage before you send messages to Claude. Its estimate helps you keep requests within the context window, the limit on how much text a model can reference while generating a response. Checking ahead matters because input that alone exceeds the window causes a 400 `invalid_request_error` ("prompt is too long") on every model.